Reviewing recent code changes is one of the conventional debugging methods in Anthropic's article "Fix software bugs faster with Claude" (October 28, 2025). The developer examines recent commits, dependency updates and configuration changes by digging through Git histories, pull request discussions and deployment logs. The article says thorough analysis can identify root causes. It also notes that dozens of changes reach production daily across multiple services, and that complex issues span repositories and involve interactions between seemingly unrelated modifications.